When a breaking change is expected to leave the vast majority of developers unaffected in practice, it doesn't have to wait for a major release of the official C# client for the Claude API. It may go out under a minor version number. A team with an unusual usage pattern could therefore meet an incompatibility on a minor upgrade. This allowance belongs to the versioning policy of the Anthropic C# SDK, which otherwise generally keeps to SemVer, the Semantic Versioning conventions, for its `Anthropic` package.